**`/simplify` after Claude Code 2.1.154**

`/simplify` is a Claude Code slash command whose behavior changed in version 2.1.154. From that release it ran a cleanup-only review covering reuse, simplification, efficiency and altitude, and then applied the fixes.

```
/simplify
```

Before the change, the command ran the full `/code-review --fix` review, which hunts for bugs. Version 2.1.152 had been the release that made `/simplify` invoke `/code-review --fix`.